Consider a request to Claude Managed Agents (beta) on Amazon Bedrock that adds an MCP toolset and says nothing about permissions. The toolset still ends up with a policy, picked in a fixed order. First choice is server-side evaluation, in which the server allows the call, denies it or asks you; that policy is named `auto`. Where it isn't available, the fallback holds every call for your approval, which is `always_ask`. An agent toolset sent without a permission policy on Amazon Bedrock follows the identical rule.